A ticket-booking company's assistant is moving off the direct Claude API and onto a cloud provider that has not been chosen yet. Its engineer depends on measuring each prompt before sending and has started sketching a home-made approximation in case the ability disappears.

Token counting, which reports a message's input tokens ahead of time, is not confined to the Claude API. It has stable availability on these platforms as well:

- Amazon Bedrock
- Amazon Bedrock (bedrock-runtime)
- Claude Platform on AWS
- Claude Models on Google Cloud (Anthropic managed)
- Claude Models on Google Cloud (Google managed)
- Microsoft Foundry

One entry has its own route. On Amazon Bedrock's bedrock-runtime, token counting is reached through Amazon Bedrock's `CountTokens` API, so the engineer should plan for that call if the company lands there. None of the listed platforms requires giving up the pre-send measurement.